**Q: When should my Electron app set the default audio and video behavior for a Zoom meeting? I was going to always do it right after the user gets in.**

Do it before the join where you can. The Join Meeting Pattern example for the Electron Meeting SDK, from the partner-built Zoom plugin in Anthropic's knowledge-work-plugins repository, lists this operational check: "Apply settings defaults (audio/video/share) before join when supported." It covers three kinds of default, for audio, video and share, and it carries a condition, since it applies only when setting them before the join is supported. Applying defaults is separate from initializing the audio, video and share controllers, which the example places last, after the app has called join/start and waited for in-meeting callbacks.